**Q: Our firm uses both Flourish and Orion. What would each one let us do inside Claude?**

Each has its own connector in Claude for Financial Advisors, Anthropic's suite of connectors and workflow skills for advisors. The Flourish connector links Claude to financial advisors' books of business, so they can work with client information, check rates, manage invitations and prepare for client meetings, all within Claude. The Orion connector brings portfolio reporting and Redtail CRM insights into Claude, where they support household reviews, opportunity analysis, meeting prep and follow-up. Meeting preparation is a use that the two connectors share.